Status 400 is what a request to a Claude Managed Agents (beta) memory store endpoint receives when it lists two beta headers together, the general one and the memory one. It is tempting to treat the newer header as an extra layered over `managed-agents-2026-04-01`, but on these endpoints it is a substitute. The fix is to drop the general header and keep only `agent-memory-2026-07-22`.